`agentpolicy stop` is the kill-switch command of openshell-policy, the reference in anthropics/claude-quickstarts (`managed-agents/self-hosted-sandboxes/openshell-policy`) that runs Claude Managed Agents tools in NVIDIA OpenShell sandboxes. It writes a stop as a ledger entry with a scope: one session, every session of an agent, of an environment or of a profile, or all sessions. The entry is recorded before anything else happens. From then on the dispatcher refuses the covered sessions through `agentpolicy stopped`, a check run before any sandbox is created, reused or restarted, and `grow`, which decides access proposals, decides nothing for them.